**`renew-cert` after a tunnel backup restore**

`renew-cert` is the renewal command for the first host of a Claude Enterprise MCP tunnel on Docker Compose once `data/` has been restored from backup. Run it from the deployment directory:

```bash
docker compose run --rm -T setup renew-cert --output=dir:/data --renew-before=720h
```

It is the last of three cases, and the first one that matches wins. With your own server certificate, copy the current one in using the certificate setup's copy command. On an added host, copy the certificate from the first host. The update is needed because the restored server certificate can be expired.